**Scoping a whiteboard-to-notes feature**

After workshops, an architecture firm has dozens of whiteboard photos and long typed minutes. A developer is asked for a tool that merges them into action notes and also produces a cleaned-up picture of each sketch.

Claude Sonnet 5 covers the first half. It accepts text and images as input, and its context window is 1M tokens, which gives room for photos and minutes together. Its output is text only, so it can describe a sketch or list what the sketch shows but cannot return a redrawn image.

One more limit shapes the design. For Claude Sonnet 5, the training data cutoff and the reliable knowledge cutoff (the date through which its knowledge is most extensive and reliable) are both January 2026. Product specifications published after that month should be supplied in the prompt.